**No new key needed to read members' saved instructions**

A Claude Enterprise organization that already holds a Compliance Access Key could, from October 15, 2026, use that same key with the `read:compliance_user_data` scope to see what members had saved as **Global instructions** in Cowork and as **Instructions for Claude** in claude.ai. The capability launched in beta. The request that returns this text goes to the Compliance API:

```
GET /v1/compliance/organizations/{org_uuid}/user_preferences
```